# Claude Sonnet 5: Specifications and What Changed from Claude Sonnet 4.6

Claude Sonnet 5 is the generation of Anthropic's Sonnet model family that launched on June 30, 2026. On the Claude API, it is selected with the model ID `claude-sonnet-5`. Its context window holds 1M tokens, and its maximum output is 128k tokens. The launch price of $2 / $10 USD per MTok (million tokens) was introductory, and on August 10, 2026 it became the standard price.

In tools and platform features, Claude Sonnet 5 matches Claude Sonnet 4.6 with a single gap: Priority Tier is not offered on Claude Sonnet 5. An application that relies on any other tool or feature supported by Sonnet 4.6 will find it supported on the newer model.

Thinking is configured differently on the two models. Adaptive thinking is on by default for Claude Sonnet 5, so a request does not have to ask for it. Manual extended thinking, the mode in which the request names a token budget, had been deprecated on Claude Sonnet 4.6 and is removed on Claude Sonnet 5. The setting below, where `N` stands for the budget, makes a Claude Sonnet 5 request fail with a 400 error:

```
thinking: {type: "enabled", budget_tokens: N}
```

The tokenizer, which splits text into the tokens that context windows and prices are counted in, is also new. Claude Sonnet 5 turns the same text into approximately 30% more tokens. That figure is an approximation, because the exact increase varies with the content and with the shape of the workload. Token counts recorded before a migration therefore understate what the same prompts use on Claude Sonnet 5.